**Decision Guide: Which Claude for Financial Services Use Case Matches Your Task?**

Claude for Financial Services includes Claude Enterprise with specialized capabilities for financial analysis. Five use cases are common, and each answers a different need.

| If you need to... | The use case is... | What the product does |
|---|---|---|
| Analyze a deal faster | Due diligence and research | Synthesizes data from multiple sources, accelerating deal analysis from weeks to days |
| See how competitors stack up | Benchmarking | Compares performance and valuation metrics across competitors, with data from multiple providers |
| Build or refresh a model | Financial modeling | Generates and updates models with real-time data and maintains full audit trails |
| Keep watch on holdings | Portfolio management | Monitors positions across portfolios and tracks performance against benchmarks |
| Write up the findings | Investment memo creation | Creates comprehensive investment materials with data-driven insights and professional formatting |

Two of these are easy to confuse because both involve benchmarks. Benchmarking compares competing companies with one another on performance and valuation. Portfolio management looks at positions held in portfolios and measures their performance against benchmarks.

Financial modeling and investment memo creation differ in what they produce. Pick modeling when the deliverable is a model that has to be generated or updated with real-time data and needs an audit trail. Pick memo creation when the deliverable is a formatted set of investment materials.

One need falls outside all five rows. Claude for Financial Services is built for research and analysis, not investment advice, and that limit applies to investment memos as much as to any other output.